**More questions in plan mode, structured MCP responses and Haiku 4.5 for Pro**

Claude Code users started receiving questions from Claude more frequently in plan mode with the release dated October 18, 2025. Pro subscribers could pick Haiku 4.5 as their model from that release on, and MCP tool responses carrying the `structuredContent` field became supported. All of this belonged to Claude Code 2.0.21, which also introduced a new tool for putting questions to the user, the interactive question tool.